**Q: Why does the Claude for Manufacturing onboarding interview ask about sites in the middle instead of at the end?**

Because several other groups depend on which plant is meant. Sites is group 6 of the ten rather than last, since three groups are site-scoped, meaning that their answers can vary by plant: time configuration (group 4), vocabulary and report depth (group 5), and the capability profile and machining data (group 7). The `onboarding` skill also gives Claude a related instruction, which is to ask whether there is more than one plant before capturing anything that varies by plant.